A developer who has built the sign-up flow but sees nothing new on the connector's listing hasn't necessarily made a mistake. Anthropic has to be asked to enable the dialog box, and until then people adding the connector don't get it. The steps for testing it and requesting review use the live server's OAuth app and not the test app. Once enabled, the dialog box offers **Continue with Claude**. This beta capability of signing in with Claude is called sign-up from your connector.